A junior associate reviewing a proposed policy change needs to see at a glance what was removed, what was added and the reason for each edit.

The `policy-redraft` skill, in the regulatory-legal plugin of Anthropic's claude-for-legal repository, sets markup conventions for exactly this. Removed wording appears as `~~struck text~~`, and new wording appears in bold. Each change also carries an inline `[Change: ...]` comment explaining why it was made: the rule, the citation and the gap being closed. The skill gives this example:

```
[Change: added biometric identifiers to the PII definition per COPPA 2025 amendments, 16 CFR 312.2 (effective Apr 22 2026) [verify]]
```

The `[verify]` tag at the end marks details that still need checking. With these comments, the associate can trace each edit to its rule without leaving the marked-up text.